**Q: I'm new to administering Claude Desktop on 3P. A colleague mentioned Claude can reply with quiz or comparison cards, but nobody here has seen one. Is there something to enable?**

There is. These ready-made cards are off by default. In Claude Desktop on third-party (3P) 20.10192.0 or later, set the configuration key `mcpAppWidgetsEnabled` to `true`, and Claude can then also answer with cards such as a comparison, a quiz, an itinerary, or a list of products.

Check one thing before you enable them. If you export session activity to your own OpenTelemetry collector and it records Claude's responses, those records leave the cards out.